A developer who has maintained a ticket-booking system for many years learns that Claude has written down the system's rules by reading its code. She asks when she gets to check them. Anthropic's article "How to prepare for AI-driven code modernization projects" (September 2026) puts her review early. Subject-matter experts (SMEs) should review Claude's work as needed, including any codebase-specific skills or extracted rules, before anything downstream relies on it. The team then refines its Claude Code workflow by applying it to small parts of the codebase. On those samples, SMEs look at three things: the changes produced, the agents' process, and the evidence that the certificate was met. The certificate is the list of conditions a change must satisfy to be considered correct. The authors note that engaging SMEs early reverses the traditional pattern, in which review comes at the end.